**`list`, `retrieve_metadata`, `delete`: file management in Python**

`list`, `retrieve_metadata` and `delete` are the three `client.files` methods that the Claude Python SDK offers for managing Files API files. `list()` returns your uploaded files. `retrieve_metadata(file_id)` returns information about a single file. `delete(file_id)` removes a file from your workspace, and a deleted file cannot be recovered.

```python
client = anthropic.Anthropic()

files = client.files.list()
file = client.files.retrieve_metadata(file_id)
client.files.delete(file_id)
```